**Reading a fixture thread: INC-2048 in the On-Call Kit**

The On-Call Kit is Anthropic's reference implementation for putting Claude in a team's incident channel, published as the GitHub repository anthropics/oncall-kit. Alongside its playbooks and templates, the repository carries a test-fixture corpus of incident threads. One of them sits at `test-fixtures/corpus/threads/INC-2048.md`, and its heading tells a reader how to treat it:

```
# INC-2048 — 2026-07-04 (FICTIONAL — test fixture)
```

That label settles the status of everything below it. The thread was made up, and no real outage, team or engineer is being reported on.

The invented exchange has three messages:

1. At 15:22 on 2026-07-04, an account called alerts-bot announces that the alert `runner-orphans` is firing.
2. A character named Dan Kovac replies without a timestamp: "orphaned agents piling up after this morning's spot reclaim. reaping + teardown patch up for review."
3. At 16:40 the same character writes that the patch is merged and the orphan count is dropping, adding "fix looks good, monitoring". The thread stops there.

The file has the features of an ordinary alert thread: an incident number, a date, a bot's notification, a responder's explanation and a follow-up. Someone who meets the 15:22 alert or the 16:40 update out of context could mistake them for incident history, but they are fixture content, and INC-2048 is not evidence of an event at Anthropic or anywhere else. The file opens with a 2026 Anthropic PBC copyright notice and the license identifier Apache-2.0, the same header that the kit's README carries.